An engineer on a game studio's tooling team has a Go agent that first plans a build fix and then carries it out. He wants to swap the system prompt between those phases, within a single run.

The Anthropic Go SDK's tool runner, the loop that passes messages between Claude and the agent's tools, keeps its conversation in a message thread by default. In that mode `System` and `Tools` cannot change during a run. They can change only if `DisableThread` is set, and that choice is made when the runner is created:

```go
runner := client.Beta.Messages.NewToolRunner(tools, anthropic.BetaToolRunnerParams{
	BetaMessageNewParams: params,
	DisableThread:        true,
})
```

With `DisableThread: true`, the runner does not use a thread and sends the whole history with every request instead. The engineer can then replace the system prompt when the planning phase ends.